The plan mode play of Claude Academy's AI-native SDLC playbook is the practice of starting Claude Code sessions in plan mode, where Claude writes a plan before editing files. Its infrastructure requirement is Claude Code with access to the repository. Its prerequisite is the intent artifact, meaning `intent.md` or `spec.md`, if one exists. A `CLAUDE.md` file helps as well.